**The `parent` of a Notion object**

`parent` is the field that records where a Notion object sits, for example under a page, a block or a data source. The Notion API reference in the notion-api skill of Anthropic's claude-tag-plugins repository says that everything has one. Its general rule is that the parent is set once, at creation, and cannot be changed via the API. The same reference does list `parent` among the container-level attributes that `PATCH /databases/{id}` updates. A parent value looks like this:

```json
{"type": "page_id", "page_id": "..."}
```